**One environment, one namespace, one Helm release**

When Claude Managed Agents sandboxes are self-hosted on Kubernetes, each environment's sandboxes belong to their own Helm release in their own namespace. Two environments therefore take two releases and two namespaces. The chart to install is published with each `sandboxes-v<version>` release at `oci://us-docker.pkg.dev/anthropic-public-registry/sandboxes/charts/cma-sandboxes`, and, as the last part of that address shows, its name is `cma-sandboxes`.